`CLAUDE_CODE_PLUGIN_PREFER_HTTPS`, set to `1`, makes Claude Code clone GitHub `owner/repo` shorthand sources over HTTPS instead of SSH. It applies to plugin install and update, and to `/plugin marketplace add` and `update`. The variable is useful in CI runners, containers, or any environment without a configured SSH key for `github.com`.

```bash
export CLAUDE_CODE_PLUGIN_PREFER_HTTPS=1
claude
```